CMA_prompt_versioning_and_rollback and CMA_operate_in_production are guided tutorials for Claude Managed Agents (CMA). CMA_prompt_versioning_and_rollback covers agent versioning, regression detection, version pinning and rollback. CMA_operate_in_production covers MCP (Model Context Protocol) toolsets, vaults that hold per-end-user credentials, webhooks and resource lifecycle. The launch-your-agent skill maps its interview's credentials question (Q3) to the production tutorial and its iteration and eval regression work to the versioning one.